Every time Hana edits the prompt behind her recipe-summarizing tool, she tries it on three favorite recipes, reads the output and guesses whether it improved. She wants a repeatable way to test prompts for Claude on Amazon Bedrock.

The "Prompt evaluations" section of the Claude Academy course Claude with Amazon Bedrock deals with this. It begins with a lesson on prompt evaluation and one on a typical eval workflow, "eval" being short for evaluation. Next come generating test datasets and running the eval. Two lessons cover grading: model based grading and code based grading. After Code based grading, Hana reaches the quiz on prompt evaluations, which is Quiz 2 of 8 in the course and is listed at 5 minutes. The next lesson after the quiz is Prompt engineering.